Ravi, a contractor who works across several clouds, configured Claude Code for a client's Google Cloud project. It asks him to log in anyway.

When Claude Code is set up for Claude Models on Google Cloud (Anthropic managed) and requests a login, or `/status` shows another provider or no `API provider` line, three checks apply:

1. `CLAUDE_CODE_USE_ANTHROPIC_GOOGLE_CLOUD` has the value `1`.
2. `claude --version` prints 2.1.307 or later. For an older version, he runs `claude update`.
3. `CLAUDE_CODE_USE_BEDROCK`, `CLAUDE_CODE_USE_FOUNDRY` and `CLAUDE_CODE_USE_ANTHROPIC_AWS` are not set. He removes them from both his shell and his settings files.

Ravi finds `CLAUDE_CODE_USE_BEDROCK` left over from an earlier job and removes it. He also has `CLAUDE_CODE_USE_VERTEX`, the switch for the separate Google managed service, and that one can stay set. After any variable change, Claude Code has to be restarted.